**I'm the admin for our company's Claude Code rollout. Can I restrict channel plugins to an approved list?**

Yes. Claude Code 2.1.84, released March 26, 2026, added the `allowedChannelPlugins` managed setting. It lets team and enterprise admins define a channel plugin allowlist, meaning the list of channel plugins that are allowed.

Two conditions are worth noting. First, `allowedChannelPlugins` is a managed setting, introduced for admins of team and enterprise organizations. Second, it concerns channel plugins in particular. Because the setting first appeared in 2.1.84, have people run `claude --version` to confirm that their installs are at that release or later before you depend on the allowlist.